**Is there a parent-span option on the Anthropic client? Its spans float at the top level of my traces.**

Nesting comes from where you make the call. Invoke the Anthropic SDK from inside one of your own OpenTelemetry spans, and the SDK's span appears under it. If that doesn't happen, recheck your tracer provider, the object that creates spans and passes them to your exporter. It needs to be set up properly and registered before the first call you want traced.

Tools have a related rule in Go. The SDK's tool runner emits a span for each tool use and hands your tool a `ctx`. Spans that the tool creates should be started from that `ctx` so that they nest under the tool span.